**`allowedWorkspaceFolders` and links into home folders**

`allowedWorkspaceFolders` in Claude Desktop should hold neither a symbolic link nor its target in two SSH host cases.

* The link leads to an SSH user's home or a folder containing one. List the working folders inside homes, such as `~/projects`, and write each path from `~` rather than from the link.
* The link leads to a hidden folder in a home, such as `~/.ssh`, or to a folder inside one. Have users work in a folder that isn't hidden and isn't their home, then list that folder.